**How BM25 processes a query**

BM25 (Best Match 25), a lexical search algorithm for retrieval-augmented generation (RAG), follows four steps in Anthropic's Claude with Google Cloud's Vertex AI course:

1. It tokenizes the query, breaking the user's question into individual terms.
2. It counts how often each term appears across all documents.
3. It weights terms by rarity, so less frequent terms get higher importance scores.
4. It returns the chunks that contain more instances of the higher-weighted terms.